audit-xls is a skill in the financial-analysis plugin of Anthropic's Claude for Financial Services that audits Excel models. Its slash command does not match its name: it is triggered with `/debug-model`. The audit covers formula tracing, hardcode detection and balance checks. A second Excel skill in the same plugin, clean-data-xls, normalizes and cleans tabular data in Excel, and it has no slash command of its own.